**Q: I'm reviewing a request to enable `allowModsToOverrideDenyRules` in Claude Code. My impression is that it affects more than deny rules. Am I right?**

You are. Besides letting a person's installed plugins answer over denies and asks on `tool.check`, this option of the `sec-default` mod lifts the whole of a second protection, called "The model's call waits for its check." That protection keeps a person's mod (a plugin whose behaviour lives in a hooks module) from carrying out the model's call before the permission check has allowed it. Once the option is set to the literal `true` in managed settings, none of that second protection applies, so the review should weigh both effects together.